A support engineer at a manufacturer has a puzzling ticket. A vendor's manual site is on the list of hosts that Claude may open, spelled correctly, and Claude still can't load it from the plant office.

In Claude Desktop on third-party (3P), `allowedEgressHosts` is the egress allowlist that the app checks before each Web Fetch request in the Claude tab. Web Fetch is the built-in tool that retrieves a URL, and in that tab it runs on the user's own device. The organization's perimeter firewall is a separate, outer layer. A host that `allowedEgressHosts` permits remains unreachable if the corporate network blocks it, and editing the key doesn't change what the firewall does.

The engineer's next step is to ask the network team whether the vendor's host is blocked at the perimeter. It has to be open in both layers for the fetch to succeed.